**Q: When the clinical-trial-protocol skill writes the statistics part of a protocol, where do the sample size numbers come from?**

They come from a saved calculation file. The Step 4 file (Protocol Operations and Statistics) of the clinical-trial-protocol skill, in Anthropic's anthropics/healthcare repository, tells Claude to use the results in `waypoints/02_sample_size_calculation.json` throughout Section 9, Statistical Considerations, which runs to about 600 lines. For Section 9.2, Sample Size Determination, the instruction is to use the exact values from that file. The calculation is performed before Section 9 is generated: the skill asks the user for parameters and runs `scripts/sample_size_calculator.py`. Values such as `effect_size`, `std_dev`, `alpha`, `power`, `n_per_arm` and `n_total` then fill the placeholders in the protocol text.